At a print shop, the quoting assistant's tool list lives in a config file whose template stamps "load later" on every entry by default. The developer is now adding the entry that lets Claude look through the catalog, and the template would stamp that one too.

On the Claude API, that entry is the tool search tool, and it must never have `defer_loading: true`. The rule covers both variants, `tool_search_tool_regex_20251119` and `tool_search_tool_bm25_20251119`. At the start, Claude's context holds only the search tool and any non-deferred tools, and at least one tool has to stay non-deferred. The developer exempts the search entry from the template so that it has only a type and a name:

```json
{ "type": "tool_search_tool_regex_20251119", "name": "tool_search_tool_regex" }
```

The paper, binding and delivery tools can keep the flag. This applies to Claude 4.5 and later models, such as `claude-opus-5-6`.